# Troubleshooting MCP connector validation in the Claude Messages API

The MCP connector (beta) links a Messages API request to remote Model Context Protocol (MCP) servers. Servers are defined in `mcp_servers`, and each is configured by an MCP toolset, a `tools` entry with `type: "mcp_toolset"`. The entries below cover what the API validates and one thing it deliberately lets through.

**A toolset points at a server that isn't defined.** Compare the toolset's `mcp_server_name` with the `name` values in `mcp_servers`. The API requires a match.

**A server has no toolset, or has two.** Every server in `mcp_servers` must be referenced by exactly one toolset. Add the missing toolset, or combine duplicates into one entry.

**The response is a 400 with error code `mcp_server_name_invalid`.** On Claude Opus 5.6 and Claude Sonnet 5.6, the API inspects server names and refuses one that is empty, too long, or contains an unsupported character. The colon in `localhost:8080` is such a character. The check also covers names inside `mcp_tool_use` blocks (the blocks recording an MCP tool call) that you send back, so look at the conversation history as well as `mcp_servers`. The error message states the limits. A short name built from ASCII letters, digits, hyphens and underscores, such as `example-mcp`, avoids the error. Renaming a server in a running conversation is covered by the Claude Opus 5.6 and Claude Sonnet 5.6 migration guides.

**A per-tool setting has no effect, and no error appears.** Check the keys of the toolset's `configs` object against the server's real tool names. Because a server's tools can change, the API accepts a name in `configs` that the server doesn't have, so a misspelled key passes validation.